# `PreToolUse` and `PermissionRequest` hooks missing from managed settings in Claude Code

Hooks of the `PreToolUse` or `PermissionRequest` type that an organization places in Claude Code's managed settings can fail to load when their entries are invalid. Each invalid entry needs attention of its own: correct it or take it out. Claude Code flags the problem with a configuration warning that begins `Managed settings contain invalid entries, including PreToolUse/PermissionRequest hooks that are NOT loaded; fix or remove each entry:` and then lists the entries.